An office manager connected a voice service to Claude months ago for a seasonal campaign. Now she wants to see what access exists and, if needed, withdraw a sign-in permission that is no longer used.

The Speko plugin in the Claude marketplace lists two tools under `agent_access` that fit this question:

```
agent_access.overview
agent_access.oauth_grant.revoke
```

The first, `agent_access.overview`, is named for viewing an overview of agent access. The second, `agent_access.oauth_grant.revoke`, is named for revoking an OAuth grant, which is the permission given through an OAuth sign-in. OAuth is also how users connect Speko in the first place, with one sign-in and no API keys to paste. She can ask Claude for the overview first and then decide whether to revoke a grant.